**Connectors shipped with the Commercial Counsel plugin**

The Commercial Counsel plugin (`commercial-legal`) in Anthropic's claude-for-legal repository ships with four connectors, all configured in its `.mcp.json` file:

- **Ironclad** handles contract lifecycle management.
- **DocuSign** covers signature status and envelope tracking.
- **Slack** lets the plugin search messages, read channels and find discussions.
- **Google Drive** lets it search, read and fetch documents.

The plugin's README labels Slack and Google Drive as the "general bucket" connectors.